# Access request review: "Give the reviewers bucket-wide read and write"

**Request:** Our reviewers can't open Safety Case files in the Cloud Storage bucket that we attached through the Admin API for Enterprise Frontier Safeguards (EFS, beta). They assumed that the setup file had granted them access, and they ask for read and write on the whole bucket.

**Decision:** Approved with a narrower scope.

**Why access is missing.** The setup file doesn't give our own team any of this access. We grant it ourselves in Google Cloud IAM.

**Where the files are.** Safety Case files sit in a folder whose name is our Anthropic organization ID. A case has a path like `<organization ID>/review-cases/<id>.json`, and a response has a path like `<organization ID>/review-responses/<case_id>.json`.

**What we grant inside that folder:**

| Folder | List and read | Create |
| --- | --- | --- |
| `transcripts/` | Yes | No |
| `review-cases/` | Yes | No |
| `review-summaries/` | Yes | No |
| `review-notices/` | Yes | No |
| `review-responses/` | Yes | Yes |

Reviewing needs list and read access to all five folders. Responding also needs the ability to create files under `review-responses/`. Read access stays limited to these folders, and create access stays limited to that one.

**Handover check.** Under EFS, reviewing Safety Cases is our team's job because Anthropic Human Review is off. Turning it off can take up to 2 hours. The workspace owner should open the Workspaces page in the Claude Console and verify in the workspace's side panel that **Case review by** reads **My organization**. Any other value means contacting our Anthropic account team before real traffic is sent.